**Rate limit of Set Plugin Installation Setting**

Set Plugin Installation Setting has a rate limit of 60 requests per minute per organization. The limit is not reserved for this endpoint: all Plugins API requests that create, change, or delete something share it. The endpoint, `POST /v1/organizations/plugins/{plugin_id}/installation_settings/{target}`, writes an organization-owned Plugin's installation setting, and like the rest of the Plugins API it is available only to Claude Enterprise organizations without HIPAA readiness enabled.